**Last I checked, `builtinToolPolicy` in Claude Desktop only took whole tool names like Bash. Can I target curl commands specifically?**

You can on v1.37937.0 (2026-08-25) and later. That Claude Desktop release changed `builtinToolPolicy` to accept argument-scoped Claude Code permission rules as keys, such as `Bash(curl *)` or `Edit(**/*.env)`, alongside bare tool names. An argument-scoped rule names the tool plus a pattern in parentheses.

The release set two limits. `WebSearch` and `WebFetch` took the bare name only, and any key that is not a usable rule is dropped with a configuration error.

Wait until your whole fleet has reached v1.37937.0 before deploying these entries. An older build treats an argument-scoped `ask` entry as an unknown tool and drops it, and that tool then runs without a prompt.